**Customer-managed encryption keys change a Claude Opus 5 migration**

Customer-managed encryption keys (CMEK) decide whether structured outputs survive a move to Claude Fable 5.2. In a CMEK organization, Claude Opus 5 supports structured outputs and Claude Fable 5.2 does not. Each request that moves from `claude-opus-5` to `claude-fable-5-2` in such an organization needs these changes:

- Remove `strict: true`.
- Remove `output_config.format`.
- Add validation of the output to the application's own code.